SEP-986, created on 2025-07-16, gives two migration recommendations alongside its Model Context Protocol (MCP) tool name format. Tool authors SHOULD update their documentation and their code to use the new format. A migration guide SHOULD be provided to assist implementers in updating their tool names. Both steps are meant to minimize the disruption to tools with non-conforming names. The proposal is a historical record, and the current MCP specification is the authority.